**Q: What date ranges does marketing-monday look at?**

The marketing-monday skill, the weekly growth briefing in Anthropic's Small Business plugin, uses a different default window for each of its three inputs. The growth pulse, which checks whether the growth engine is working, covers the last 7 days. Reviews cover the last 90 days. The competitor watchlist, the owner's saved list of competitors, is checked for what has happened since the last run. A single brief therefore puts one week of growth numbers alongside 90 days of reviews and the competitor changes since the previous brief.